Canned labels such as "Searching..." are all that users of a grant-writing assistant see while it works, because the developer mapped each tool name to a fixed string. She would prefer Claude's own words about what it found, without mixing in its reasoning.

Progress updates, a beta feature, are the notes that Claude writes between tool calls. Her model, `claude-opus-5-6`, delivers them as `thinking` blocks, although short remarks stay `text` on that model. She needs two things in the request: thinking `display: "updates"` and the beta `thinking-display-updates-2026-08-18`. After that, any `thinking` block that contains text is an update and can replace the canned label.

The value `display: "summarized"` would also fill update blocks with text, but it leaves her unable to tell an update from reasoning. For a status line that holds only updates, `"updates"` is the value that fits.